A Slack admin at a logistics firm attached some data connections to an operations channel, and a recurring job there relies on them. Dispatchers can now have Claude use their own calendars and drives in that channel, and she wonders whether the recurring job will start drawing on a dispatcher's personal accounts.

Anthropic's changelog of September 24, 2026 addresses this for Claude Tag (beta): "scheduled routines keep using the connectors an admin attached to the channel." The personal connectors feature lets Claude Tag use a user's own calendar, drive, or CRM accounts for a request that user makes in the channel, and nobody else can use them. Scheduled routines stay on the admin-attached connectors. Her recurring job therefore continues with the connectors she attached, while a dispatcher's own connectors serve that dispatcher's requests.